The second SemVer exception in the Anthropic C# SDK concerns practical impact. It covers changes that aren't expected to impact the vast majority of users in practice, and it allows them in a minor version even when they are backward-incompatible. Strict Semantic Versioning would assign a new major version to any breaking change. For the `Anthropic` package, which .NET applications use to call the Claude API, the expected effect on real users is one factor in choosing the number.